# Planning customer outreach after a Linked billing change

Some changes to a Linked billing app need action from the customers themselves. Linked billing (beta, Claude API) charges a product's Claude usage to each customer's own Claude organization. The app's operator service account is the account that bills, either with its own credential or through a customer's OAuth access token. Two kinds of request can go to a customer. *Approving again* repeats the original approval with the existing user profile and no unlinking. *Linking again* is a separate procedure.

| Situation | Whom to contact | Request |
| --- | --- | --- |
| You want a refresh token for a linked customer | That customer | Approve again for `billing:attribution offline_access` |
| You changed the operator | Each customer whose tokens you use | Link again |
| You archived the operator | Every customer | Link again with the existing user profile |
| You archived the earlier default workspace too soon | Customers without a refresh token | Approve again once a new default workspace is chosen |

Each row has a condition to handle on your side.

- **Refresh token:** Turn on **Offline access** on the **Permissions** tab first. The code exchange returns a new connection ID, which replaces the one you stored.
- **Changed operator:** With operator-only authentication turned off, only customers' own access tokens can bill, so requests as the new operator can't cover the gap.
- **Archived operator:** Linking again takes a person with the Admin or Billing role at the customer. Agree on a time with them before you begin unlinking, and afterward store the new connection ID and OAuth tokens over the earlier ones.
- **Archived workspace:** These customers stay linked, although their access token stops working within a few minutes. Customers who had a refresh token must link again instead.